`private_key_jwt` is a value that an MCP (Model Context Protocol) client can give `token_endpoint_auth_method` in its Client ID Metadata Document, the JSON file hosted at the HTTPS URL that serves as its client_id. SEP-991 (created 2025-07-07) notes that this works because the client metadata can provide public key information. Public clients use "none" instead.

```json
"token_endpoint_auth_method": "private_key_jwt"
```

The proposal is Final and preserved as a historical record, and the current MCP specification gives the authoritative requirements.